A developer at a subtitle-editing service has decided that failed coding tasks get a second try with Claude Opus 5.5, but she is unsure how hard the first try should work. Starting in the middle feels safest to her.

The choice concerns the starting effort level, the setting that exchanges cost for intelligence. Anthropic computed these policies task by task from its September 2026 Claude Opus 5.5 runs on a SWE-bench Pro subset, each re-running failures at `high`:

| First attempt | Solved | Cost (USD) |
| --- | --- | --- |
| `low` | 96.4% to 97.5% | about $0.17 |
| `medium` | 96.0% to 97.1% | about $0.24 |
| `high` | 96.9% | $0.31 |

Starting at `medium` or `high` cost more than starting at `low`, and the solve rates were similar. She can begin at `low` and verify the pattern on her repository.